For a museum's exhibit-label generator, a developer needs the agent's finished label files on local disk. Saving each under the name the agent chose looks convenient, but in Claude Managed Agents `f.filename` is untrusted and must not be used as a path. The local path is built from `f.id`.

Here `files` is the result of the beta TypeScript call `client.beta.files.list` scoped to the session. Each download returns a response that becomes a `Buffer` and is then written out:

```typescript
import fs from "fs";

const outDir = `session_files/${session.id}`;
fs.mkdirSync(outDir, { recursive: true });

for (const f of files.data) {
  if (!f.downloadable) continue;
  const resp = await client.beta.files.download(f.id);
  const buffer = Buffer.from(await resp.arrayBuffer());
  const outPath = `${outDir}/${f.id}`;
  fs.writeFileSync(outPath, buffer);
  console.log(`Saved ${f.filename} to ${outPath}`);
}
```

Every label ends up at `session_files/${session.id}/${f.id}`, and the filename appears only in the log line.